What used to be a harmless `nil` is an exception in Claude API Ruby SDK v2 (API version `2026-10-21`). Asking a user or assistant message for `clear_at` or `output_config` raises `NoMethodError`, so code that reads these beta attributes across a mixed list of messages should restrict the call to system messages. The class that still has both attributes is `BetaSystemMessageParam`.